# Questions and answers: user profiles on Claude API Workspaces

**How is a user profile attached to an existing Workspace?**
Send its ID as `user_profile_id` in the body of Update Workspace, `POST /v1/organizations/workspaces/{workspace_id}`:

```json
{"user_profile_id": "uprof_01SDCCSbTxrXDpWc1phhtcfK"}
```

**What changes for inference traffic?**
Every inference request through the Workspace has to name this user profile. A request naming no profile is rejected, and so is one naming another profile.

**Can the profile be switched or taken off later?**
No. After it is set, it can't be replaced or removed. Resending the same ID has no effect. The profile itself can't be deleted until all Workspaces that have it are archived.

**Which Workspaces can't take a user profile?**
The default Workspace can't have one. The field also can't be set on a Workspace whose External Key, the encryption key configuration in `external_key_id`, isn't bound to that user profile.

**What does `storage_profile_mismatch` mean?**
This HTTP 400 code, found in `error.details.error_code`, reports that the Workspace's storage and its user profile don't match. Two states are valid: the Workspace and its storage share the same user profile, or neither has one.

**Why does the update fail with `user_profile_cleared`?**
An earlier delete of a user profile removed it from the Workspace, and such a Workspace can't have a user profile attached again. The API returns HTTP 400, and the way forward is a new Workspace created for the user profile.